Realized thinking tokens that stay flat after effort is raised are a signal to stop climbing. In a cost search that lays Claude models out as rows and effort levels as columns, the remaining cells to the right in that row would repeat the same configuration at greater cost, so none of them is worth an eval run. The condition is called a dead effort dial, it applies to that model family, and it should be ruled out before crediting the higher setting.